Alerts at a city transit agency are grouped by message text, so the job that brings Claude into depot Slack channels appears to have three separate bugs. The on-duty developer suspects that they share a cause.

They do. The Claude Tag API (beta, Claude Enterprise organizations only) uses any of three messages for the single code `slack_channel_set_up_settings_conflict`, status `409`:

```text
the settings changed while this request ran; read them again and retry
```

```text
the place was removed while this request ran; read it again and retry
```

```text
the channel changed while this request ran
```

Here "place" means a channel or workspace. Grouping on `error.details.error_code` merges the three alerts. Each one means that another change overlapped the setup request, and no setting was stored apart from the reply mode exception. The returned channel ID is unreliable, so the job resends the setup request if it's still needed.